Grace runs the data tooling for a small bookshop chain. Her Python assistant on Claude with Amazon Bedrock now receives a single request that lists several jobs, such as checking stock in two stores. She began copying each tool's logic into a new function and quickly had duplicates to maintain.

The copying is unnecessary. The request comes through a batch tool, a developer-defined tool that invokes multiple other tools, and its handler can reuse `run_tool`, her existing function that runs a tool by name:

```python
def run_batch(tool_input):
    batch_output = []
    for invocation in tool_input["invocations"]:
        tool_name = invocation["name"]
        args = json.loads(invocation["arguments"])

        tool_output = run_tool(tool_name, args)
        batch_output.append({"tool_name": tool_name, "output": tool_output})

    return batch_output
```

`run_batch` loops through the invocations and extracts each tool name. It decodes the arguments, which arrive as a JSON string, and calls `run_tool`. The returned list has one entry per invocation, with the keys `tool_name` and `output`.